**Is there any reason to concatenate `partial_json` myself, or can the Anthropic SDK do it?**

Let the SDK do it where it offers an accumulator helper, meaning code that joins the `partial_json` fragments of a streamed tool call into the full input for you. In the Python SDK, for example, you can call `stream.get_final_message()` on a `client.messages.stream(...)` stream and read the complete input:

```python
final_message = stream.get_final_message()
for block in final_message.content:
    if block.type == "tool_use":
        print(block.input)
```

Manual accumulation fits two situations: your SDK has no such helper, or you want full control over how the input is assembled. In those cases you append each fragment to a string and do a guarded parse on `content_block_stop`.